**Mechanically, what happens when Claude Code delegates to a subagent?**

Three things happen. First, Claude Code spins up a separate context window for the subagent, which is an isolated assistant that handles the delegated task. Second, inputs flow into that new context window, and the subagent does its work there, apart from your main conversation. Third, a summary comes back to the main session. That summary is focused, carrying just the information you need, so the main context window stays clean while the task itself is carried out in the subagent's own window.